**Get Federation Issuer (Claude API)**

Get Federation Issuer is the Claude API endpoint that retrieves a single federation issuer by its ID. A federation issuer is an external OIDC identity provider registered with the organization. The request has this form:

```
GET /v1/organizations/federation_issuers/{federation_issuer_id}
```

The caller places the issuer's ID, which begins with `fdis_`, in the path and receives a `FederationIssuer` object in return. The call needs an OAuth access token with the `org:admin` scope, and Admin API keys are not accepted.